**Q: My messages in Claude for Outlook keep failing, and the error on screen is pretty vague. What should I send to IT?**

Select Copy error details, or the copy icon, next to the error, then paste the result into a text editor. When Claude for Outlook connects through your organization's LLM gateway or cloud provider, three parts of that text show what failed:

- The `status` line shows the HTTP status.
- The `model` line shows the model ID that Outlook sent.
- The text under `Raw error` shows what your gateway or cloud provider said.

If you don't manage the connection yourself, send this text to your IT team. They can check whether the gateway or Microsoft Foundry resource serves the ID on the `model` line and allows your token to call it.